The tone spectrum of `/draft-response`, the reply-drafting skill in Anthropic's customer-support plugin, is a table that pairs eight situations with a named tone. Good news or wins is Celebratory, a routine update is Professional, and a technical response is Precise. Delayed delivery is Accountable and bad news is Candid. An issue or outage is Urgent, an escalation is Executive, and billing or account matters are Precise.